When one catalogue line's book hours already cover the labor for other catalogue numbers, the desk_agent eval's made-up Acme Insurance manual pays no labor on those other numbers anywhere on the estimate, provided the including line survived the area and duplicate checks; the parts themselves remain payable. Ordinary labor is the smaller of billed or book hours, times the smaller of the shop's rate or the cap for its state and labor type. Parts go at billed price or Appendix A catalogue list price, whichever is lower. These rules belong to step 9.4, adjusted repair cost, in Anthropic's claude-cookbooks.